`SKILL.md` is the single file that holds the whole flow of Contract Reasoning, the skill in Anthropic's experimental Claude for Healthcare plugin that answers questions across contract documents with verified citations. The session the user talks to runs it. Its stages are bootstrap, plan, scope, sweep, triage and the chat answer, and the plan stage contains the flow's one confirmation pause. It is the file to read or edit to understand or change run behavior.